**Trusted Devices: plans and who turns it on**

Trusted Devices, which requires a verified device for Claude Code Remote Control, is available on Pro, Max, Ultra, Team, and Enterprise plans. It is off by default. On Team and Enterprise plans, an Owner turns it on, and the requirement then applies to each member of the organization. On Pro, Max, and Ultra plans, you turn on **Require trusted devices** yourself in your settings, on the Cowork or Account page, and it applies to you alone.